A food writer is skeptical of kitchen gadgets. In her experience, timers and video tutorials assume everyone cooks at the same pace. Before covering a new AI cooking device, she wants to know what people who tried it actually said.

Anthropic's case study on Gambit Robotics reports on that. After six months of testing across multiple prototypes, the most consistent user feedback was that Gambit's real-time, recipe-specific guidance is what sets it apart. The Claude-powered system adapts as people cook, whether they move faster, slower or out of order. The case study adds that personalization combined with long-running context, meaning the memory of the session so far, becomes an engine for adaptive cooking guidance. In her article, she should note that the feedback came from testing on prototypes.